The `"titles"` value of `thinking.display` asks the Claude Messages API for thinking titles, the beta status lines that stream while Claude thinks. It has a fallback. When a request can't get titles, the API handles `"titles"` as though the value were `"omitted"`. A request that doesn't stream is one such case. The fallback doesn't cover a missing beta header: without `thinking-display-titles-2026-12-01`, the value returns a 400 error.